**Stopping an async request that is already in flight (Java SDK)**

Before 2026-12-09, an asynchronous call made with the Anthropic Java SDK kept running in the background until it finished, even after its future was canceled. Version 3.19.0 changed that on Java 9 or later: the HTTP request is aborted, retries stop, and any late response is closed. Ending the future with `orTimeout` or `completeExceptionally` does not have this effect, and the request continues. What triggers the abort is canceling the `CompletableFuture` that the asynchronous API method returned.